The proposal-builder skill in Anthropic's Small Business plugin treats a "silent assumption" as a failure mode in its gotchas file. A silent assumption is one the owner knows about but the customer never saw, and the file says this is not protection. A pricing assumption belongs in the customer-visible text with its consequence named, as in the file's example:

```
This price assumes roof access by the existing ladder. If a crane or lift is
required, add USD 1,800.
```

Written this way, a potential dispute is converted into a pre-agreed change order.